**Controlling model access at the provider itself**

A cloud platform owner at a retail chain runs Claude Desktop on the chain's own inference provider, the service that receives the app's model requests. He wonders what happens if someone drops the company's app settings, or sends requests to the provider from a different app entirely.

The control he needs lives in the provider's access policies. There he sets who can send model requests to the provider, and the rule applies whichever app or configuration the requests come from. It doesn't depend on a device staying on the Enterprise Admin Console's settings, which a user can stop using by signing out, deleting the app data, or setting up another provider in the app.

Two other controls also keep applying in that case: `forceLoginOrgUUID` in a machine-level managed profile, and network controls at the firewall or secure web gateway.